Oliver's company is retiring a reporting tool that a longtime customer uses every Monday. His first attempt at the email spends four paragraphs on upcoming improvements and mentions the retirement near the bottom.

The `/draft-response` skill in Anthropic's customer-support plugin has an approach for delivering bad news, which it illustrates with a feature sunset (retiring a feature), a delay or a can't-fix. The first instruction is "Be direct — don't bury the news". The message then explains the reasoning honestly, acknowledges the impact on this customer specifically, offers alternatives or mitigation, and provides a clear path forward.

The approach agrees with the skill's core principle of honesty: never overpromise, never mislead and never hide bad news in jargon. Applied to Oliver's email, it moves the retirement to the top.